**Troubleshooting: "I already pay for Claude, so why does the API cost extra?"**

**Symptom.** You hold a paid Claude subscription, you start to use the Claude API or the Claude Console, and you find that it requires its own payment.

**Is something wrong with the account?** The separate charge is expected. A paid Claude subscription does not pay for the Claude API and Console, and using them is paid for separately.

**Which plans does this apply to?** It applies to the Pro, Max, Team and Enterprise plans alike. Moving from Pro to Max, or from Team to Enterprise, will not remove the separate payment, because all four subscriptions are treated the same way on this point.

**How to tell which interface is involved.** There are five ways to access Claude: Chat at claude.ai, Claude for iOS, Claude for Android, Claude Desktop, and the Claude Console / API. The Console / API is its own entry, apart from the other four. If the interface that you are trying to use is that fifth one, the separate payment applies to you whichever of the four paid plans you have.

**What to do.** Treat API and Console use as a second cost. When you estimate what you will spend on Claude, put the subscription on one line and the Claude API and Console on another.